Decagon's Claude-powered support agents let end-users resolve issues without human intervention in most cases, according to Anthropic's Decagon case study. CTO Ashwin Sreenivas said the agents complete tasks for customers instead of only answering questions. His example was a refund: the agent checks the customer's eligibility, processes the refund through the payment system, and handles all the steps a human agent would have done.